A freelance developer named Tobias has inspected the responses from his client's Zoom App and wants to know exactly which extra lines each response must carry to pass Zoom's review.

According to the Zoom Apps security guide in the partner-built Zoom plugin (anthropics/knowledge-work-plugins), Zoom's security review requires five HTTP headers, which the guide calls OWASP headers, on all responses:

```
Strict-Transport-Security: max-age=31536000
X-Content-Type-Options: nosniff
Content-Security-Policy: frame-ancestors 'self' zoom.us *.zoom.us
Referrer-Policy: same-origin
X-Frame-Options: ALLOW-FROM zoom.us
```

The first forces HTTPS for 1 year. The second prevents MIME type sniffing. The Content Security Policy line allows Zoom to embed the app, and `Referrer-Policy` limits referrer information. The last one, `X-Frame-Options`, is described as legacy frame control. Tobias should check every route, since the requirement applies to all responses and not only to the home page.